An Organization Admin on Claude Platform who wants to dedicate a workspace to a single customer, with that customer's own Amazon S3 or Google Cloud Storage bucket, can do it in the Claude Console without an API call. The admin ticks **Use this workspace exclusively for one of your customers**, selects **Enterprise Frontier Safeguards**, picks the customer's bucket for each of the two storage settings, and chooses any key registered for that customer. All of these choices belong to **Create workspace**, which starts from the Workspaces page at https://platform.claude.com/settings/workspaces.